# Code review: checkpoint handling in a custom Access Transparency log verifier

This Python draft verifies events against the Access Transparency transparency log (beta), read through the Claude Platform Compliance API. A checkpoint is a signed commitment to the log's tree size and root hash. The helpers and attribute names are the author's own.

```python
def accept(saved, fresh, required_keys):
    if not any(signature_ok(fresh, k) for k in required_keys):
        raise Rejected()
    if fresh.size < saved.size:
        raise Rejected()

def included(event, proof):
    leaf = leaf_hash(rebuild(event, version=0x01))
    return walk(leaf, event.index, proof.path) == proof.checkpoint.root
```

**`any` is too lenient.** A newly fetched checkpoint needs a valid signature from every required key. The one-signature rule belongs to checkpoints saved earlier, and that signature must come from a key that was signing at save time. Confirm also that `signature_ok` selects the line named for your origin whose first 4 decoded bytes equal `key_hash`, then checks the remaining bytes with `public_key`.

**The append-only check covers one case of three.** Failing on a smaller tree is correct. Equal sizes must also have equal root hashes, and a larger tree needs a verified RFC 9162 consistency proof from the saved size and root to the new ones.

**`0x01` is hard-coded.** A leaf version is a fixed field set, and an event must be rebuilt under each version whose fields include every optional field it has as a string. Hash each rebuild and walk the audit path at the event's index. One match with the root verifies the event. No match means the served event differs from what the log committed.

**`proof.checkpoint` is trusted blindly.** An inclusion proof response may bring a checkpoint other than yours. Check its origin line and signatures, then tie it to your history with a consistency proof, before comparing roots.